Claude Platform on AWS has three prerequisites for API calls besides IAM permissions and outbound web identity federation. The AWS account must be active and subscribed to the service. The AWS CLI must be installed and configured. A workspace ID is also required: create the workspace from the AWS Console after account setup, then read its ID under **Workspaces** in the Claude Console or on the AWS Console service page.